**Design note: global or per-project placement of `create-mcp-app` in Claude Code**

A skill is a folder. It contains instructions and resources that an AI coding agent loads when they are relevant, and it teaches the agent a specialized task. The `create-mcp-app` skill teaches the creation of MCP Apps, interactive UI applications for the Model Context Protocol. Installing it manually therefore means copying a folder, and in Claude Code the destination determines where the skill is available.

Both options below assume a local clone made with `git clone https://github.com/modelcontextprotocol/ext-apps.git`.

**Global placement** makes the skill available in all projects. It fits a developer who expects to build MCP Apps in several codebases. The target on macOS/Linux is `~/.claude/skills/`:

```bash
cp -r ext-apps/plugins/mcp-apps/skills/create-mcp-app ~/.claude/skills/create-mcp-app
```

On Windows the target is `%USERPROFILE%\.claude\skills\`, which PowerShell writes with `$env:USERPROFILE`:

```powershell
Copy-Item -Recurse ext-apps\plugins\mcp-apps\skills\create-mcp-app $env:USERPROFILE\.claude\skills\create-mcp-app
```

**Project placement** limits the skill to a single project by putting it in `.claude/skills/` within the project directory. It fits the case where one codebase alone involves an MCP App. The commands create the directory before copying. For macOS/Linux:

```bash
mkdir -p .claude/skills && cp -r ext-apps/plugins/mcp-apps/skills/create-mcp-app .claude/skills/create-mcp-app
```

For Windows PowerShell:

```powershell
New-Item -ItemType Directory -Force -Path .claude\skills | Out-Null; Copy-Item -Recurse ext-apps\plugins\mcp-apps\skills\create-mcp-app .claude\skills\create-mcp-app
```

All four commands copy recursively, with `-r` for `cp` and `-Recurse` for `Copy-Item`, since the thing being copied is a whole folder.